**After switching the primary model, which fallbacks still work?**

Changing a request from `claude-opus-5-5` to `claude-opus-5-6` is a reason to recheck its `fallbacks` entries, because server-side fallback (beta) validates them against the requested model's own list of permitted targets. The Claude API can show that list. Call `GET /v1/models/{model}` for the new model, include the `server-side-fallback` beta, for instance `server-side-fallback-2026-07-01`, and read the field named `allowed_fallback_models`.